The `update` skill in Anthropic's productivity plugin (anthropics/knowledge-work-plugins) syncs tasks by having Claude check which external task sources are available and fetch the open or in-progress tasks assigned to the user. One possibility is a project tracker such as Asana, Linear or Jira, used if an MCP for it is available. The other is GitHub Issues, used if Claude is in a repo:

```bash
gh issue list --assignee=@me
```

If no sources are available, Claude skips ahead to the step that triages stale items.